An engineering manager, Sofia, kept asking in chat what was inside a given plugin release and who had made it. Her Claude Enterprise organization's administrator, Ben, wanted to answer from data.

Both answers appear in the example response of the Get Plugin Version endpoint, part of the Claude API's Plugins API. `components` is an array whose entries have `name`, `description` and `type`, and `created_by` gives a `type`, a `user_id` and an `email_address`:

```json
{
  "components": [
    { "description": "description", "name": "review-pr", "type": "skill" }
  ],
  "created_by": {
    "email_address": "user@example.com",
    "type": "user_actor",
    "user_id": "user_01WxYzAbCdEfGhJkMnPqRsTu"
  }
}
```

Here the version holds one skill named `review-pr`, and its creator has the type `"user_actor"`. Ben can read the contents from the array and the contact from `email_address`.